**A check that comes before the invitations**

The account manager for an invoice-tagging product has drafted a bulk email inviting all sixty clients to apply to Anthropic, with a link in each message. The product runs on Claude and is a non-promptable offering. The developer is asked to generate the links by Friday.

One step comes first. When customers apply directly to Anthropic for Enterprise Frontier Safeguards (EFS), a platform with a non-promptable offering checks which customers it can serve with EFS before it sends any links. That covers both links in the Claude Platform flow: the "Apply from a vendor's link" instructions and the enrollment link created for a customer's user profile.

The developer holds the email, completes that check, and then onboards clients one at a time, starting with a user profile whose `access_type` is `application`. Clients are served as customers without EFS until the final onboarding step.